**Q: Store `access_policies` for the Claude Office add-in in an Entra extension attribute?**

No. `access_policies`, the JSON array of allow and deny statements that gates the add-in's features, belongs in the manifest or in the bootstrap endpoint, the HTTPS endpoint you host that returns per-user configuration. There are two reasons. First, Anthropic's Entra app carries eight keys as extension attributes, and `access_policies` is not among them. Second, an attribute is capped at 256 characters, and a policy with more than one statement soon outgrows that limit anyway.